**Which Zoom web sessions reach 1080p**

Up to 1080p is the figure for 1:1 calls built on the Zoom Video SDK for Web, and the ceiling falls to 720p for small groups. For larger sessions no fixed number is given, and resolution is described as adaptive. These three levels appear under the heading "Resolution tiers" in the Zoom plugin's Video SDK Web reference, a partner-built file in the anthropics/knowledge-work-plugins repository.